A business school lecturer preparing a class on AI in deal work needs a simple way to explain why basic model skills matter so much to bankers. Divya Mehta, founding product manager at the finance AI platform Hebbia, gave one in July 2026 when discussing Claude Fable 5's gains in Hebbia's testing. "It comes down to two seemingly fundamental qualities: the ability to find the right information from a dense data set, and then synthesize it correctly," she said. She added: "These seem like fundamental model capabilities, but they have massive impact when we think about finance and research workflows." The lecturer can frame the class around those two steps, finding and synthesizing, noting that Hebbia's customers decide on analyses spanning thousands of dense documents.